Code that reads a refused Claude API request depends on three kinds of detail: which fields the response carries, at what point it arrives, and how it appears in the feature being used. Batches, threads, compaction, and Managed Agents each get a description of how a refusal shows there. Claude Platform collects these details under Refusal responses, part of its reference on refusals and fallback.